An internal checklist at a bicycle manufacturer ticks off "safeguards bucket linked" as soon as the request goes out. The request, for a warranty-triage assistant's Claude workspace, came back with a 400 about the other bucket field.

The tick is wrong. With External Storage, the customer-owned storage of Enterprise Frontier Safeguards (in beta), the Admin API attach request can carry both `safeguards_storage` and `transcripts_storage`. When it refuses the bucket in `transcripts_storage`, a failed check changes nothing, which leaves `safeguards_storage` unattached as well.

The error decides what follows. A `check` of `already_registered`, or an error saying storage can't be attached for transcripts yet, goes to the Anthropic account team. `transcripts_support` has separate handling by bucket type. For any other check, the developer fixes what its `message` says and sends the request again.